A backend engineer on a Team plan has connected several MCP servers and installed a few plugins in Claude Code, and he suspects one of them is eating his allowance. Rather than disabling them one by one, he can run `/usage` and read the Attribution part of the plan breakdown, which is available on Pro, Max, Ultra, Team, and Enterprise plans. It splits recent usage among skills, subagents, plugins, and each MCP server separately, giving every one a percentage of the total.

A server's percentage includes only the requests that consumed one of that server's tool results. The version matters here: before Claude Code v2.1.222, a single call to an MCP server caused every later request to be charged to that server in the breakdown, so older versions made its share look larger than it was.